Before a Claude Code slash command file is written, its author settles what the command is for and how far it reaches, which arguments it requires, and which tools it needs. Next comes picking a suitable location, making a `.md` file named after the command, and putting a basic prompt in it. These are steps one and two, design and file creation, of the workflow in the plugin-dev command-development skill (anthropics/claude-plugins-official).